`thinking: { type: "adaptive", display: "summarized" }` asks the Claude API for adaptive thinking with a readable summary of it. On Claude Opus 5.6 and Claude Sonnet 5.6, that summary is delivered only after the thinking block it belongs to has finished. Streaming the request, for example with `client.messages.stream` in the TypeScript SDK, does not bring summary text any earlier on these two models, so code should not expect it during the block.